With a single afternoon to tighten up a public library's book-recommendation agent, a part-time developer wonders where those hours do the most good.

Securing a deployment on Claude Managed Agents (beta) serves two goals: limiting what agents can reach and do, and protecting the Claude API credentials. Anthropic ranks the settings by importance, so she can work from the top and stop when time runs out:

1. Where the agent runs, in a cloud or self-hosted sandbox.
2. Limits on the network.
3. Credentials kept in vaults.
4. Restrictions on web search and web fetch.
5. Approval of risky actions.
6. The smallest tool set the agent needs.

Further down the same ranking are keeping untrusted input away from powerful tools, session budgets, an optional IP allowlist, optional offline transcript review, and monitoring with retention review.